**Worked example: from a bug report to a pull request in Claude Code**

A developer must fix a login failure. The report is written up in Notion, and the code is reviewed through pull requests.

**Connecting the systems.** The developer already has the `gh` CLI installed and signed in, so Claude can open pull requests and read review comments without being told how. A CLI is usually the simplest route into another system, and for an unfamiliar one it is enough to point Claude at `--help`. For the report, the developer uses MCP, which is how Claude Code reaches systems that lack a CLI, and adds the server from the shell:

```bash
claude mcp add --transport http notion https://mcp.notion.com/mcp
```

In a new session in the same project, `/mcp` shows the server.

**Supplying a check.** Claude stops once work looks done, so a request with nothing to run would leave the developer to find any mistakes. The prompt therefore asks for a failing test that reproduces the bug, followed by the fix. With a pass-or-fail result available, Claude edits the code, runs the test, reads any failure, corrects it and reruns, while the developer does something else.

**Looking at the app.** After Claude reports completion, the developer runs `/verify` in the session. Claude builds the app, runs it and looks at the result, which catches the kind of problem that tests and typechecks miss.

**Getting an independent reader.** Last, the developer runs `/code-review` in the terminal. A fresh subagent with no view of the conversation reviews the diff, and the developer then asks Claude to open the pull request.